A platform that Anthropic has approved and that authenticates with gcloud can list the versions of an eligibility list by sending `Authorization: Bearer $(gcloud auth application-default print-access-token)`. It adds `anthropic-version: 2026-10-21` and `anthropic-beta: platform-efs-attestation-2026-11-05`, and passes the policy attestation key as the `policy` query parameter. Those pieces form a GET call to the beta List Eligibility Lists method on Google Cloud (Anthropic managed), whose URL includes the project from `$ANTHROPIC_GOOGLE_CLOUD_PROJECT`.

```
https://claude.googleapis.com/v1/projects/$ANTHROPIC_GOOGLE_CLOUD_PROJECT/locations/global/claudeOrganization/invoke/v1/user_profiles/eligibility_lists
```